**Keeping web access on, but narrower, for a Claude Managed Agents agent**

Turning web access off completely is not the only option when an agent pulls in too much fetched content, returns results for the wrong region, or visits sites you would rather exclude. Claude Managed Agents, which is in beta, offers a cap on fetched content, a search location, and domain lists. All three are settings on the `web_search` and `web_fetch` entries of the `configs` array inside the agent's `agent_toolset_20260401` toolset. Agents on Amazon Bedrock have no web fetch or web search tool to configure this way.